When the intervention under study is a device, the safety analysis has to capture problems tied to the device itself: how often it malfunctions and in what way, infections related to it, and cases where it has to be removed or revised. If rates for a predicate device are available, they serve as a point of comparison. Anthropic's clinical-trial-protocol skill, published in the life-sciences repository, groups these items as Device-Related Complications within section 9.4.4 of the protocol it generates.